A student finishing a course project has completed Zoom's sign-in steps and now holds a long string that starts with `eyJ`. He wants to fetch his own profile as a first test but does not know where the string goes.

That string is the access token, the credential that Zoom returns in the `access_token` field with `token_type` set to `bearer`. The zoom-oauth skill in the partner-built Zoom plugin (anthropics/knowledge-work-plugins) shows that it is sent in the `Authorization` header of the API call, after the word `Bearer`:

```bash
GET https://api.zoom.us/v2/users/me

Headers:
Authorization: Bearer {ACCESS_TOKEN}
```

Two details differ from the request that obtained the token. The API call goes to `api.zoom.us`, while token requests go to `https://zoom.us/oauth/token`, and it uses `Bearer` with the access token in place of `Basic` with the encoded Client ID and Client Secret.